**A construction-time failure that points to the wrong HTTP package**

Python code that built a Claude API client successfully on `anthropic` 0.x can raise `TypeError` on 1.x before sending any request:

```python
import httpx
from anthropic import Anthropic

client = Anthropic(http_client=httpx.Client())  # TypeError on 1.x
```

The cause is an old-`httpx` client given as `http_client=`. Fixing that line alone may leave other inputs unconverted, since timeouts (`Timeout`), limits (`Limits`), transports (`HTTPTransport(...)`, `AsyncHTTPTransport`, `MockTransport`) and any `AsyncClient` fall under the same breaking rule. Each of them has to come from `httpx2`, the fork of `httpx` that 1.x runs on.